Stage-by-stage rollout with a health check in between is how one Anthropic example agent handles the actual deployment. Services go out in dependency order, health is monitored once each stage completes, metrics and logs are validated, and success is the condition for moving to the following stage. In the sample `enterprise-devops` Claude Code plugin, the deployment-orchestrator agent names this part of its process the Execution phase.